The proxy, `mcp-proxy`, sits between the tunnel client and the private Model Context Protocol (MCP) servers in a Claude Enterprise MCP tunnel. It decrypts each request from Claude, compares the request's hostname with its routes (named pointers to servers' internal URLs), and forwards the request to the matching server. When that server answers, the proxy returns an encrypted response, which travels through `tunnel-client` to Claude.